Hana's recipe app has just run an ingredient lookup that Claude requested, and she needs to hand the answer back so that it is tied to that exact request. Typing "the lookup returned 12 eggs" as ordinary text loses the link. The Claude API's beta Messages endpoint (POST `/v1/messages`) provides the `tool_result` content block (`BetaToolResultBlockParam`) for the job. Two fields are required: `type: "tool_result"` and `tool_use_id`, a string matching `^[a-zA-Z0-9_-]+$` that identifies the tool call being answered. Everything else is optional: `content` for the output, the boolean `is_error`, `status`, `cache_control` and `toolset_name`. She can send `status` or `is_error`, but never both in the same block.

```json
{
  "role": "user",
  "content": [
    {"type": "tool_result", "tool_use_id": "call_pantry_4", "content": "eggs: 12"}
  ]
}
```